A wealth projection in a household drift analysis consists of the percentile bands the analytics platform returned, in nominal and real terms. It is a hypothetical range simulated from forward assumptions and is neither a forecast nor a plan result. It appears only if the advisor accepted that read, as do thematic / factor exposure and concentration & flagged issues, whose fund-health flags are moved to the Fund health line. All three are attributed to the platform and never to Claude. They sit under Further reads in the drift-analysis template of the portfolio-rebalance-review skill, part of Claude for Financial Advisors from Anthropic.